When a Zoom App shows an empty panel or fails to load, the Zoom plugin for Claude points to three usual suspects. A developer can check whether the domain appears in the Marketplace allowlist, whether the app was opened in an ordinary browser without the preview/demo mode that this requires, and whether the dev tunnel is missing HTTPS or mixed content is being blocked. These are listed as the most common causes in the plugin's checklist "Forum-Derived Top Questions (Zoom Apps)", under the heading "App won't load / blank panel".